The team behind a bird-identification chat for hikers wants each turn of a long conversation cached, and asks whether server-side storage takes care of that. It doesn't. A message thread, the beta Messages API feature in which later requests carry only new messages (header `message-threads-2026-08-12`), caches nothing for you.

To cache every turn, include a top-level `cache_control` field on every request of the thread: the create request that opens it and each continue request that follows. The API then applies it to the last cacheable block of that request's `messages`, so you don't mark message blocks yourself.

The top-level `cache_control` is one of the thread's fixed fields, which have to stay the same across its requests. A mismatch in fixed fields returns a 400 with `thread_fingerprint_mismatch`, so decide on caching at the create request, or start a new thread to change it.